A setup that forwards your SSH agent, ports, or X11 when you run `ssh` in a terminal doesn't carry over the same way to Claude Desktop. When Desktop connects to a remote machine to run Claude Code in an SSH session, it switches agent, port, and X11 forwarding off for that connection. One SSH config setting also goes unused: Desktop skips `RemoteCommand`, even if your terminal logins depend on it, for example to enter a container.